**Q: I'm catching up on Claude Code's built-in commands. What changed for `/config`, `/doctor` and `/stats` in version 2.1.6?**

Each of the three commands gained one feature in Claude Code 2.1.6:

- `/config` gained search functionality for quickly filtering settings.
- `/doctor` gained an Updates section, which shows the auto-update channel and the available npm versions (stable/latest).
- `/stats` gained date range filtering. Pressing `r` cycles between Last 7 days, Last 30 days and All time.

To narrow your statistics to a recent period, for example, run `/stats` and press `r` until it shows Last 7 days.